**Missing Slack permission `users:read`**

`users:read` is the Slack permission that Claude Tag needs in order to check a channel for guests. Claude runs that check before replying when **How should Claude work in channels with guests** is set to **Restrict** or **Channel only** for the channel's scope. If the app install predates the permission, Claude replies in the channel: "Claude can't check this channel for guests because it's missing the required Slack permission (users:read)."